Get Version retrieves exactly one version of a skill from the Claude Platform Skills API. Its path carries two placeholders, `{id}` for the skill and `{version}` for the version:

```
GET /v1/skills/{id}/versions/{version}
```

Dropping the final segment gives List Versions (`GET /v1/skills/{id}/versions`), and dropping the whole versions part gives Get Skill (`GET /v1/skills/{id}`). Delete Version uses the same two-placeholder path with the `DELETE` method.